Getting the best performance after moving off Claude Opus 4.6 can require some adjustment of prompts and harnesses, Anthropic wrote on April 16, 2026. The reason it gave is that token usage shifts in the newer model for two causes: the tokenizer has been updated, and the model is inclined to do more thinking when effort is set higher, particularly in the later turns of long sessions. The replacement model with both of these changes is Claude Opus 4.7.